The workbook defined by the Excel Output Spec, a reference file of the tabular-review skill in the corporate-legal plugin of anthropics/claude-for-legal, has four sheets in a fixed order. Sheet 1, `Review`, is the main grid. Sheet 2, `Flags`, is the verification work queue. Sheet 3, `_schema`, holds the column definitions. Sheet 4, `_summary`, holds counts and the verification reminder text.